**Q: We're adding an ARM64 build of our Zoom Meeting SDK app for Windows. What does the packaging look like there?**

Remove the `bin/aomhost` directory, then copy eight Microsoft Visual C++ runtime DLLs. The deployment guide in the partner-built Zoom plugin, part of Anthropic's knowledge-work-plugins repository, gives this ARM64 list:

```
msvcp140.dll
msvcp140_1.dll
msvcp140_2.dll
msvcp140_atomic_wait.dll
msvcp140_codecvt_ids.dll
vccorlib140.dll
vcruntime140.dll
concrt140.dll
```

This list is far shorter than the ones for x64 and x86: it contains no `api-ms-win-*` files and no `ucrtbase.dll`. It is also the only one of the three architecture lists that includes `msvcp140_atomic_wait.dll`.